A florist's ordering assistant has four bug reports. It sometimes chats when it should check stock. It looks up roses, vases and delivery slots one at a time. Order details occasionally arrive with fields missing. Customers stare at a blank screen until the whole reply lands.

Each report has a counterpart among the Messages API features of Claude Models on Google Cloud (Anthropic managed):

- Skipped stock checks: forced tool use.
- One-at-a-time lookups: parallel tool use; programmatic tool calling is supported too.
- Missing fields: structured outputs, with strict tool use.
- Blank screen: message streaming, with fine-grained tool streaming.

None of these has a beta label. If the shop later wants to change instructions partway through an order, mid-conversation system messages are supported, while mid-conversation tool changes and turn-scoped system messages are in beta. Model support appears in the **Availability** section of each feature's page.